**From the string `2026-04-15T00:00:00Z` to a credential expiry**

An OAuth token's expiry may be on hand as text such as `2026-04-15T00:00:00Z`. Before the Anthropic Java SDK can use it on an MCP OAuth credential in a Claude Managed Agents vault (the beta store for MCP server credentials), the text is parsed into a `java.time.OffsetDateTime`. The builder method that receives the parsed value is `expiresAt`.

```java
var expiry = OffsetDateTime.parse("2026-04-15T00:00:00Z");

var builder = BetaManagedAgentsMcpOAuthCreateParams.builder()
    .mcpServerUrl("https://mcp.slack.com/mcp")
    .accessToken("xoxp-...")
    .expiresAt(expiry);
```